A missing add-back in a cashflow calculation, a revenue assumption linked to the wrong place across tabs, or flawed logic in a net working capital estimate is the kind of finance-specific error that generalist Excel AI tools wouldn't catch, according to an Anthropic case study. Crunched detects such errors with a dedicated system and proprietary logic. Both belong to the layer of finance and Excel knowledge that the company adds to Claude, the foundation of its AI Excel analyst.